Before any session can reference an agent, that agent has to exist. The Claude Managed Agents beta lets you make one through curl, the `ant` CLI or an SDK. From Python, pass a name, a model, a system prompt and the pre-built toolset as keyword arguments on a configured `client`:

```python
agent = client.beta.agents.create(
    name="Coding Assistant",
    model="claude-opus-5-6",
    system="You are a helpful coding agent.",
    tools=[{"type": "agent_toolset_20260401"}],
)
```

The method doing the work here is `client.beta.agents.create`.